The security rules in the Claude Cookbooks contributing guide cover how contributors handle credentials: never commit API keys or secrets, and use environment variables for sensitive data. The same guide, CONTRIBUTING.md in anthropics/claude-cookbooks, shows how a notebook reads its key from the environment:

```python
import os
api_key = os.environ.get("ANTHROPIC_API_KEY")
```